An ordinary click presses and lets go in one step, and that is a problem for Dmitri, who tests a music-practice app in which a piano key sounds only while the mouse button stays down. The computer toolset in the Claude API's beta Messages API has separate actions for the two halves. `left_mouse_down`, whose input type is `BetaComputerLeftMouseDownInput`, presses and holds the left mouse button at the current cursor position. `left_mouse_up`, whose input type is `BetaComputerLeftMouseUpInput`, releases the left mouse button. Since the press happens wherever the cursor currently is, the pointer has to be over the piano key before `left_mouse_down` runs. In Dmitri's code, a tool-use block with `name: "left_mouse_down"` starts the hold, and a block with `name: "left_mouse_up"` ends it.